The `x-api-key` header is an alternative place to send an Admin API key on Claude Platform, whether a Console or an Enterprise one. The general form, valid for a key and for an access token with the `org:admin` scope, is a bearer credential:

```
Authorization: Bearer <credential>
```

The `x-api-key` alternative is described for keys; an `org:admin` token goes in `Authorization`.